Dmitri's recipe search tool sometimes produces a result longer than the size cap he set. He wants to shorten it without leaving the caller unaware that items were dropped.

For MCP servers already on v1 of `@modelcontextprotocol/sdk`, the mcp-builder skill's Node/TypeScript guide in anthropics/skills shows a truncation pattern; new servers should use the v2 guide instead. `CHARACTER_LIMIT` is the maximum response size in characters, set to 25000. When the result exceeds it, the tool keeps about half the items, and at least one:

```typescript
if (result.length > CHARACTER_LIMIT) {
  const truncatedData = data.slice(0, Math.max(1, data.length / 2));
  response.data = truncatedData;
  response.truncated = true;
  response.truncation_message =
    `Response truncated from ${data.length} to ${truncatedData.length} items. ` +
    `Use 'offset' parameter or add filters to see more results.`;
  result = JSON.stringify(response, null, 2);
}
```

The `truncated` flag marks the cut. The `truncation_message` states the item counts before and after, and advises using the `offset` parameter or adding filters to see more.